A product manager at a telehealth company wants a voice assistant that patients will feel comfortable talking to, and she wonders whether any voice company has built its conversations around warmth instead of scripted replies. Anthropic's case study on Hume AI describes one such company. Hume AI uses Anthropic's Claude to power natural, empathetic voice conversations, and the stated purpose is to help Hume's own customers build trust with their users. The case study names three areas where those customers work: healthcare, customer service, and consumer applications. Her telehealth product falls in the first. The conversations run on EVI, Hume's voice-to-voice AI platform, which Hume integrated with Claude so that Claude's language abilities work alongside EVI's voice processing.